A revenue field that returns `0.0` may mean the company earns nothing, or it may mean the data provider simply has no figure. The second case is common and the first is rare, so an implausible zero should be treated and reported as unknown. The same plausibility judgment applies to a `null` count or an empty date. Anthropic's Small Business plugin asks this of its skills because, by the account of its "Absent is not zero" file, most APIs blur the difference between zero and absent.